**The 1-year refresh token expiry and related cases**

A refresh token in Linked billing (Claude Platform OAuth, beta) expires after 1 year. As that date nears, link the customer again: unlink them, then have them give a new approval. The same remedy applies to a connection with a refresh token when:

* The token was lost or leaked.
* You lost the response from the code exchange.
* You changed your app's operator service account and you use this customer's OAuth tokens.

Billing through the connection pauses between the unlink and the new code exchange.